A `callout`, on the Word path of the `k12-lesson-plan-creation` skill (anthropics/k12-teacher-skills), where `lesson.json` is rendered into Word documents, marks the few moments a teacher must not miss. A lesson phase reads as plain script with at most one or two callouts. Teacher asides such as watch-fors and confer prompts are `labeled` or `instructions` blocks. The standard is quoted verbatim once, in the target-standard callout assembled from `shared`, the file's registry of content used across pages.